**One line that opens a terminal workflow to Claude**

An app built on the Claude Messages API may need Claude to inspect directories, kick off scripts or run test suites. No custom tool has to be designed for that, because Anthropic supplies one ready-made. In Python, the `client.messages.create` call gains this argument:

```python
tools=[{"type": "bash_20250124", "name": "bash"}]
```

That argument enables the bash tool at its current version, `bash_20250124`. Execution stays on the developer's side: Claude names a command, the app runs it and sends back the output.